**The Docker Compose stack for self-hosted Claude Managed Agents**

The Docker Compose stack starts self-hosted Claude Managed Agents on a single machine. It has three parts: the server, the PostgreSQL database that the server uses, and a set of workers. The workers run each session in a sandbox container of its own. Once the stack is up, a developer can chat with an agent from a terminal and confirm that the agent's tool calls ran in a sandbox container. The stack is meant for development, not production.